**Letting Claude work with Paddle account data**

A Paddle user who wants Claude to read their account data and act on pricing, billing, and integration workflows can find a plugin for that purpose on the Claude marketplace. Its one-line description reads: "Read your Paddle account data and take actions across pricing, billing, and integration workflows." The plugin is named Paddle, and its address is claude.com/marketplace/plugins/paddle.